The audit script at a podcast-advertising network loops over every Claude workspace to check caps, yet the workspace where the oldest service runs never shows up in its report. That service sits in the default workspace, and the List Workspaces endpoint omits the default workspace unless the request passes `include_default=true`. Adding that parameter completes the list.

The IDs matter because the Rate Limits API reads overrides one workspace at a time, at `/v1/organizations/workspaces/{workspace_id}/rate_limits`, and needs a value such as `wrkspc_01JwQvzr7rXLA5AGx3HKfFUJ` in the path. List Workspaces suits a script that must discover IDs. For a one-off lookup, the Workspaces page in the Claude Console, at `platform.claude.com/settings/workspaces`, shows them too. The rate limits call requires Admin API credentials, and a key scoped to a single workspace is not accepted.